**How do I get a look at my Anthropic Interviewer data, or ask for it to be erased?**

Start with Anthropic's Privacy Policy, which explains your rights and how to exercise them, or contact Anthropic directly. For Anthropic Interviewer sessions completed on or after September 29, 2026, you may have rights over your Study Participation Data, such as the right to access it or delete it. Whether you have those rights depends on where you live. Study Participation Data is what Anthropic collects through this consumer-product research survey tool: your responses, associated survey or study metadata, associated account data, and participation metadata such as timestamps and session identifiers.